The Quo plugin for Claude carries the tagline "Surface call insights and missed opportunities." Quo is a business phone system, and connecting it gives Claude access to a team's customer conversations. That access spans three kinds of data: calls, text messages, and contacts.